`@anthropic-ai/bedrock-sdk` and `@anthropic-ai/aws-sdk` are both AWS-related packages for the Anthropic TypeScript SDK, but they target different platforms. The first serves Amazon Bedrock and provides two clients, `AnthropicBedrockMantle` and `AnthropicBedrock`. The second serves Claude Platform on AWS, provides the `AnthropicAws` client, and is available in beta.

```bash
# Amazon Bedrock
npm install @anthropic-ai/bedrock-sdk

# Claude Platform on AWS (beta)
npm install @anthropic-ai/aws-sdk
```